Deleting a cloud session can pause the scheduled tasks that run in that session, and since version 2.1.323 the Delete dialog warns of it. A scheduled run that cannot begin, because its settings demand a sandbox unavailable in the place it runs, now triggers a failure notification. New sessions on a self-hosted environment can also be started with No repository chosen in the repository picker. All three changes belong to Claude Code on the web.